The category-and-attributes skill belongs to SEO Optimize Listing for Etsy, a plugin in the Claude marketplace. It checks whether an Etsy listing is in the right category and fills in the listing's attributes, such as colour, occasion or size. The skill is meant for when a seller asks about categories, attributes or item details.